**Q: I think in characters and words, not tokens. How much text is the Claude Opus 5.6 context window?**

A: The window is 1M tokens, which comes to roughly 2.5M Unicode characters or about 555k words. Those numbers apply to the current tokenizer (the component that splits text into tokens), introduced with Claude Opus 4.7.

Be careful with older conversions. Claude models that predate that tokenizer fit about 750k words into 1M tokens, noticeably more text for the same count. You may also see that 200k tokens is roughly 150k words, which works out to the same ratio as the 750k figure. For sizing a Claude Opus 5.6 prompt against its 1M window, use 555k words or 2.5M characters.